**Setting up an agent that will rarely come back to the user**

If a coding agent on Claude Sonnet 5 is designed to run with few user interactions, the information it depends on has to arrive early. Supplying it clearly and accurately can help the model work with more autonomy and intelligence, and can hold down the additional tokens spent after user turns. The place for what to do, why, and within which constraints is the first human turn.